**Managing an installed plugin from the Plugins page**

An installed plugin, opened under **Plugins** in Claude Desktop for Claude for Government, offers three kinds of management. The user can see what the plugin provides, turn it on or off, or remove it. Removal lasts on that device: a removed plugin stays removed there, and this holds even for a plugin that administrators set to install automatically.